# Reference Sheet: The Deliverable Package of Skill 9

A researcher who completes the full workflow of the scientific-problem-selection meta-framework (Skill 9, in the bio-research plugin of Anthropic's knowledge-work-plugins repository) ends with a package of about 20-25 pages of documentation plus supporting materials. This sheet covers its core documents, communication materials and reference library.

## Core documents

Each of Skills 1-8 contributes one document to an organized folder:

| File | Length | Skill |
|---|---|---|
| `01_Problem_Ideation.pdf` | 2 pages | 1 |
| `02_Risk_Assessment.pdf` | 2 pages | 2 |
| `03_Impact_Assessment.pdf` | 2 pages | 3 |
| `04_Parameter_Strategy.pdf` | 2 pages | 4 |
| `05_Decision_Tree.pdf` | 1-2 pages | 5 |
| `06_Adversity_Playbook.pdf` | 2-3 pages | 6 |
| `07_Problem_Inversion.pdf` | 1-2 pages | 7 |
| `08_Integrated_Plan.pdf` | 4-6 pages | 8 |

## Communication materials

Three files present the project to other people: `Presentation_3slides.pptx`, `Summary_1page.pdf` and `Elevator_Pitch.txt`.

## Reference library

The library is a single file, `Key_Papers.pdf`. It is an annotated bibliography of 30-50 papers, arranged under four headings: Ideation, Technical, Impact and Pivots.

Its size matches the reading that Skill 9 suggests tracking during the workflow, roughly 30-50 papers in total. Ideation in Skill 1 supplies the largest share, at ~10-15 key papers. Risk assessment in Skill 2 adds ~5-10 technical papers, and impact assessment in Skill 3 adds ~5-10 impact exemplars. The smaller contributions are ~5 parameter lessons from Skill 4 and ~3-5 pivot examples from Skill 6.